A handler that checks for `APIError` in the Anthropic TypeScript SDK catches more than connection failures and 4xx or 5xx responses. It also matches deliberate cancellations. If you call `abort()` on a `client.messages.stream()` stream, or abort the `AbortSignal` that was supplied as a request's `signal` option, the SDK raises an error that passes the same check. The class for these user-initiated cancellations is `APIUserAbortError`.